**Why a Claude Code question closed by itself**

If you return to Claude Code and find that a multiple-choice question has disappeared and Claude kept working, the question's auto-continue timer ran out. Options you had ticked before leaving were submitted, and Claude was told you might be away from your keyboard, so it used its own judgment and may re-ask later. This behavior of the `AskUserQuestion` dialog is opt-in and comes from the `askUserQuestionTimeout` setting. By default questions remain open, and they also wait regardless of the setting in background sessions, screen reader mode, and Remote Control sessions.